**I assumed Claude Tag's PR subscriptions were only for pull requests my teammates opened. Is that right?**

No. A subscription, meaning Claude follows a GitHub pull request and posts in your Slack thread when it updates, behaves identically whether a person or Claude opened the pull request. Claude Tag can therefore open a draft for a change you handed off and then track that same draft. Add a line such as "subscribe to your own PR" to the request. From then on, CI results and review activity show up as posts in the thread, and the only reason left to visit GitHub is to review the finished change.